**Q: We have an eval suite and we're fixing our agent so it stops breaking preserved thinking on the Claude API. How do we show the fixes actually helped?**

Run the migration as an A/B/C experiment, called the three-arm protocol, on one frozen set of inputs. On models with preserved thinking, such as Claude Fable 5.1, editing earlier turns invalidates later `thinking` blocks. The `drop_block` setting makes the API drop that reasoning instead of failing the request.

The three arms are:

1. Your harness (the code that builds requests) as it is today.
2. That same harness with `drop_block` set.
3. The fixed harness, also with `drop_block` set.

Keep the inputs identical across all three arms so the results can be compared. The protocol applies when the project already has an eval.